**Glossary of hillclimb/v2 report terms**

These terms describe parts of `state.json`, the JSON file from which a hillclimb eval's `report.html` is rendered. A *variant* is one version under test, and *vN* is the variant with number N.

**Binary metric.** A `Metric` with `kind: "binary"`. The report prints a percentage followed by the count, n/N.

**Cumulative diff.** The `diffs.cumulative` list on a `Variant`. It sets vN against the baseline and is recomputed from snapshots.

**Errors record.** The optional `errors` object on a `Variant`, with a numeric `total`, a `by_class` map from class name to count, and a numeric `truncated`. It accounts for failed attempts in `errors.jsonl` plus `status:truncated` rows. None of these attempts is part of any mean.

**Float metric.** A `Metric` with `kind: "float"`, displayed as mean±sd.

**Incremental diff.** The `diffs.incremental` list. It sets vN against vN-1 and is taken from `change.patch`. Entries in both diff lists are `{ rel_path, unified_diff }` string pairs.

**Judge metric.** A `Metric` with `kind: "judge"`. The score is a float, and every rep (repeated run of a case) has an `explanation`.

**Mixed chip.** The marker shown when a variant's `model` field lists more than one model. That field is typed `string | string[]` and holds the distinct `row.model` values.

**PerfField.** The description of a runtime field that the report should surface. It has a string `id`, and `label` and `unit` are optional strings.

**Rationale.** The `change_rationale` string on a `Variant`, written in markdown and rendered above the diffs.